The file `small-business/skills/speed-to-lead/reference/qualification.md`, in the GitHub repository anthropics/knowledge-work-plugins, is a reference file for the speed-to-lead skill in Anthropic's Small Business plugin. It holds the business owner's criteria for qualifying leads, stored once and reused on every run. Its first instruction to Claude is "Read this before asking anything." The reason it gives is that re-interviewing the owner about their criteria each time makes a skill built for speed feel slow.